**Can my `read:plugins` Admin API key read a sibling org's plugin archive if I set `organization_id`? Also, is that parameter ever required?**

Your key can't. On the Download Plugin Version Archive endpoint of the Plugins API (Claude Enterprise organizations only), reading a different organization is reserved for a `read:org_audit` or `read:compliance_org_data` key created for all of a parent organization's linked organizations. Any other key, yours included, may pass only its own organization's ID as `organization_id`, and naming another organization returns a 404.

As for the second question, yes: the query parameter is optional in general, but a key with no organization of its own must always pass `organization_id`.